Under CMEK (customer-managed encryption keys), Anthropic encrypts certain data at rest that Claude stores, but the key belongs to the customer and stays under the customer's control. That control allows three actions. The customer can rotate the key, can audit how the key is used, and can remove Anthropic's access to it. The key itself is created in the customer's own AWS KMS, Google Cloud KMS, or Azure Key Vault.